Her bot joins the weekly town hall without trouble, but an internal tools engineer at a museum can't find where the objects for handling sound and text messages are supposed to come from. In the Zoom Meeting SDK for Windows, these objects are called feature controllers, and they are obtained from the meeting service. That is the `IMeetingService` pointer her program already created with `CreateMeetingService(&meetingService)` in order to join. The partner-built Zoom plugin's Windows Meeting SDK skill shows the calls for audio and chat:

```cpp
IMeetingAudioController* audioCtrl = meetingService->GetMeetingAudioController();
IMeetingChatController* chatCtrl = meetingService->GetMeetingChatController();
```

The skill describes each controller as a singleton and notes "33 more controllers available" beyond these two. Getting the controller is the first step of the skill's universal pattern; she then implements an event listener, registers it with `SetEvent()` and calls the controller's methods.